# Three Ways to Present the Same EKS Token to the Claude API

With Workload Identity Federation (WIF), an EKS pod holds a projected service-account token on disk, for instance at `/var/run/secrets/anthropic.com/token`, and exchanges it for an access token. The exchange can be driven at three levels.

## By hand, to verify a setup

POST JSON to `https://api.anthropic.com/v1/oauth/token` from inside the pod:

```json
{
  "grant_type": "urn:ietf:params:oauth:grant-type:jwt-bearer",
  "assertion": "<contents of the projected token file>",
  "federation_rule_id": "fdrl_...",
  "organization_id": "00000000-0000-0000-0000-000000000000",
  "service_account_id": "svac_...",
  "workspace_id": "wrkspc_..."
}
```

When it works, the reply holds an `access_token` that starts with `sk-ant-oat01-` and an `expires_in` counted in seconds.

## With explicit credentials in the Python SDK

The same four IDs become arguments, and `IdentityTokenFile` supplies the token. Exchange and refresh are the SDK's job.

```python
import anthropic
from anthropic import IdentityTokenFile, WorkloadIdentityCredentials

client = anthropic.Anthropic(
    credentials=WorkloadIdentityCredentials(
        identity_token_provider=IdentityTokenFile(
            "/var/run/secrets/anthropic.com/token"
        ),
        federation_rule_id="fdrl_...",
        organization_id="00000000-0000-0000-0000-000000000000",
        service_account_id="svac_...",
        workspace_id="wrkspc_...",
    ),
)
```

## From the environment alone

If the Pod spec defines the five federation variables, the SDK reads them automatically and the constructor takes no arguments.

| Variable | Holds |
|---|---|
| `ANTHROPIC_IDENTITY_TOKEN_FILE` | Path of the projected token |
| `ANTHROPIC_FEDERATION_RULE_ID` | `fdrl_...` |
| `ANTHROPIC_ORGANIZATION_ID` | Organization ID |
| `ANTHROPIC_SERVICE_ACCOUNT_ID` | `svac_...` |
| `ANTHROPIC_WORKSPACE_ID` | `wrkspc_...`, required when the rule covers multiple workspaces |

```python
import anthropic

client = anthropic.Anthropic()

message = client.messages.create(
    model="claude-opus-5-6",
    max_tokens=1024,
    messages=[{"role": "user", "content": "Hello from EKS"}],
)
```